**Per-tenant `CLAUDE_CONFIG_DIR` is giving me long transcript paths in the Claude Agent SDK. Any way to shorten them?**

Set `CLAUDE_CODE_PROJECT_DIR_NAME` in the `env` option, which keeps the transcript paths under the tenant's config directory short. It is an option when two conditions hold: each config directory serves one working directory, and you are not passing a `SessionStore`, the adapter that mirrors transcripts to durable storage. There is also a version floor. You need TypeScript Agent SDK v0.3.234 or later, or Python Agent SDK v0.2.140 or later, so check your installed version before relying on the variable.